**Step by step: how a `/build-dashboard` request proceeds**

The build-dashboard skill in Anthropic's Data Analyst plugin (`data`, in the anthropics/knowledge-work-plugins repository) lays out a seven-step workflow for Claude to follow when producing an interactive HTML dashboard.

1. **Understand the dashboard requirements.** Five things are settled before any building starts. Purpose is one of executive overview, operational monitoring, deep-dive analysis or team reporting. Audience is who will use the dashboard. Key metrics are the numbers that matter most. Dimensions are what users should be able to filter or slice by. The data source is a live query, pasted data, a CSV file or sample data.
2. **Gather the data.**
3. **Design the layout.** A standard pattern is adapted to the content. The top holds 2-4 KPI cards, each showing a headline number. The middle holds 1-3 charts for trends and breakdowns, and the primary chart gets the largest area. A sortable, scrollable detail table for drill-down can go at the bottom, but it is optional. Depending on complexity, filters are placed in the header or in a sidebar.
4. **Build the HTML dashboard** as a single self-contained file.
5. **Implement chart types.**
6. **Add interactivity.**
7. **Save and open.** The skill has Claude save the result as an HTML file under a descriptive name, such as `sales_dashboard.html`, and open it in the user's default browser. Claude is then to confirm that it renders correctly and give the user instructions for updating the data or customizing the dashboard.